Giving defenders first access to an attacker's view of their own systems was the aim Anthropic named for one of its security programs. The capability in question comes from models at the level of Claude Mythos, which let an organization inspect its software as a skilled attacker would and close gaps before anyone else gets through. "We built Project Glasswing to give defenders that capability first," Anthropic wrote on October 6, 2026, referring to the limited access program it had launched earlier that year.